**Was the Claude changelog post about zero data retention with Enterprise Frontier Safeguards a general availability release?**

No, it carried the Beta label. The Claude changelog entry dated December 17, 2026, titled "Offer zero data retention with Enterprise Frontier Safeguards to your eligible customers," announced the capability as a beta available that day. Its other tags placed it under Security for department and API for account type. The entry addressed companies building products on Claude, telling them that they could now offer their eligible customers zero data retention (ZDR) with Enterprise Frontier Safeguards (EFS).